Authenticating a request that reads a project's tags takes a key meeting two conditions: it is an Admin API key at the organization level, and it has been given the scope for reading project tags. These conditions apply to the Claude Admin API's Get Project Tags endpoint, in beta for eligible Claude Enterprise organizations. The scope's exact name is `read:project_tags`.